`string`, `int`, `float` and `bool` are the native PHP 8 scalar types that the Claude PHP SDK converts when it builds a JSON schema for structured outputs, the feature that makes Claude answer in JSON matching a schema. They map to `"string"`, `"integer"`, `"number"` and `"boolean"`, in that order. The class below uses all four.

```php
use Anthropic\Lib\Concerns\StructuredOutputModelTrait;
use Anthropic\Lib\Contracts\StructuredOutputModel;

class Hike implements StructuredOutputModel
{
    use StructuredOutputModelTrait;

    public string $trailName;   // "string"
    public int $stops;          // "integer"
    public float $distanceKm;   // "number"
    public bool $isLoop;        // "boolean"
}
```